**Update Federation Issuer (Claude API, beta)**

Update Federation Issuer is the Claude API endpoint `POST /v1/organizations/federation_issuers/{federation_issuer_id}`. It partially updates a federation issuer, an external OIDC identity provider registered with the organization. The `federation_issuer_id` path parameter identifies which issuer to change. Six body parameters exist, and every one is optional: `check_jti`, `issuer_url`, `jwks`, `jwks_polling_disabled`, `max_jwt_lifetime_seconds` and `name`. In the request below, `$OAUTH_TOKEN` holds an OAuth access token with the `org:admin` scope, which the endpoint requires.

```bash
curl https://api.anthropic.com/v1/organizations/federation_issuers/$FEDERATION_ISSUER_ID \
    -H 'Content-Type: application/json' \
    -H 'anthropic-version: 2026-10-21' \
    -H "Authorization: Bearer $OAUTH_TOKEN" \
    -d '{"name": "github-actions"}'
```